A freelance web designer keeps her clients' photos and clips in Cloudinary and already works with Claude on most days. She wonders whether the two can be connected so that her media library is reachable from the assistant.

The Claude marketplace has a listing for this, called Cloudinary Asset Management, at claude.com/marketplace/plugins/cloudinary-asset-management. It presents the Cloudinary Asset Management MCP Server, a server that supplies a set of named tools for managing Cloudinary assets such as images, videos, and files. To connect it, the designer opens the listing and uses its "Add to Claude" link, which opens in a new tab. The same page lists the server's tools by name, among them `upload-asset` and `search-assets`, so she can see what it covers before adding it.